Substitution of `environment_variable` vault credentials in Claude Managed Agents (beta) swaps the sandbox's opaque placeholder for the real secret in request headers and the request body only. A secret embedded in the URL path is never substituted. Path-secret endpoints, such as Slack incoming-webhook URLs, therefore can't be vaulted. Use header-based authentication for such services. For Slack, that means a bot token in the `Authorization` header, posting through `chat.postMessage`.